**Who holds the clock in Claude ticket routing**

Timing in a Claude-based ticket router follows from one question: which side begins the work? A router is a service wrapped around a script that has Claude classify the intent of a support ticket, and something has to tell that service when to act.

In the push-based approach, the support ticket system holds the clock. It triggers your code with a webhook event, and your routing service responds by classifying the intent and routing the ticket.

In the pull-based approach, you hold the clock. Your code runs on a given schedule, pulls the latest tickets and routes them at pull time. Owning the schedule means owning its frequency, which can be wrong in either direction.

Consider two illustrative schedules for the same support queue. The first pulls every few seconds, although tickets arrive far less often than that. Many of those pulls find nothing new, and this is the risk of a frequency that is too high: the router might make unnecessary calls to the support ticket system. The second pulls once a day. A ticket that arrives just after a pull waits for the next one, because routing happens only when the code pulls. This is the risk of a frequency that is too low: routing might be overly slow.

Raising the frequency shortens the wait and adds calls, while lowering it removes calls and lengthens the wait. A team that picks the pull-based approach, which is the easier one to implement, sets its schedule with both effects in view.